A quality-review app highlights "what Claude said" and "what the employee typed." Its first row attributes `[system prompt content not shown]` to the employee, and every assistant row is presented as Claude's confirmed words.

Two `provenance` types in the Claude Compliance API's local session transcripts (Claude Enterprise, sessions on users' machines) correct both mistakes. The `provenance` field describes how a message's content was captured.

`synthetic_marker` identifies records the endpoint generated itself, such as the stand-in for the system prompt. That marker can have `role` set to `user`, though no person wrote it. `client_asserted` identifies assistant messages that the client supplied as conversation history and that could not be matched to a captured response, so their authorship is not verified.

Both kinds begin with a bracketed explanatory `text` block flagged `truncated: true`. The app can style markers as system notes and badge client-asserted messages as unverified.